Why does a Claude Managed Agents script leave behind a growing list of unused agents, wait on a create call each time it starts, and get nothing out of agent versioning? All three symptoms share one cause: the script builds its agent (the stored configuration of model, system prompt and tools) afresh on each run. Agents are persistent resources, so the earlier ones stay around as orphans. The line responsible is an `agents.create()` call executed per run, and moving it to one-time setup with a saved ID addresses all three.